# How account, history, and model affect Claude Haiku 5.5 thinking blocks

A thinking block is a content block that carries a model's reasoning. An application sends it back in later Messages API requests so that the conversation keeps that reasoning. For a block produced by Claude Haiku 5.5, three things decide whether sending it back works: the account, the content before the block, and the model that receives it.

**The account.** A Claude Haiku 5.5 thinking block works in the account that produced it and in accounts linked to that one, and nowhere else. If any other account submits it, the API removes the block before it reaches the model. The request still succeeds, but the model answers without that reasoning.

**The preceding content.** The block remains valid only as long as nothing sent ahead of it has changed. That covers the `system` prompt, the `tools`, and all earlier messages, which is why conversations with Claude Haiku 5.5 should be append-only: new turns go on the end and old content is left alone. The test for this is called the prefix check. A failed prefix check sometimes produces a 400 error and sometimes does not, so an application has to identify and handle both outcomes.

**The receiving model.** Claude Haiku 4.5 is unable to read thinking blocks written by Claude Haiku 5.5. When a request to Claude Haiku 4.5 contains them, the API drops them and reports no error.

The failures look different from the caller's side. A wrong account and a move to Claude Haiku 4.5 both end in a dropped block with no error, while an edited history can end either way.